A newly hired legal operations analyst installed a plugin on Monday and tried to adjust its settings right away. Instead of a list of options, she was told to run setup first, and she wonders why.

The `/ai-governance-legal:customize` skill, in the AI Governance plugin of Anthropic's anthropics/claude-for-legal repository, tells Claude to begin by reading two files: the plugin config and the shared company profile one level up.

```
~/.claude/plugins/config/claude-for-legal/ai-governance-legal/CLAUDE.md
~/.claude/plugins/config/claude-for-legal/company-profile.md
```

If the plugin config doesn't exist, or still holds `[PLACEHOLDER]` values, Claude is to reply: "You haven't run setup yet. Run `/ai-governance-legal:cold-start-interview` first — customize is for adjusting a profile you already have." The cold-start interview is the first-run setup that builds the profile. Her fix is to complete it and then return to customize.